An architecture studio's IT generalist knows the address of the office's outbound relay but not which containers need it to make the drawing-index server available in claude.ai.

For an MCP tunnel in Claude Enterprise deployed with Docker Compose, that relay is a forward proxy, and its address goes into two services in `docker-compose.yaml`. `tunnel-client` already has an `environment` key, so the line joins it. `setup` has none, so the key is added:

```yaml
setup:
  environment:
    HTTPS_PROXY: http://proxy.example.corp:3128
tunnel-client:
  environment:
    TUNNEL_ID: ${TUNNEL_ID:?}
    HTTPS_PROXY: http://proxy.example.corp:3128
```

The excerpt omits the services' other keys, and the address is an example to replace with the studio's own, starting with `http://`. One exception applies: if the `setup` service was deleted because the deployment uses its own server certificate, that part is skipped and only `tunnel-client` gets the line.